**Before bumping Anthropic's Java SDK to v3, I want to grep for breakage from the enum removal. Where should I look?**

Search your imports under `com.anthropic.models.beta` for `agents`, `deploymentruns`, `deployments`, `dreams`, `environments`, `memorystores`, `sessions`, `userprofiles`, and `vaults`. Nearly all the removed enums in v3 (Claude API version 2026-10-21) were the required `type` of a class in those beta packages. A typical one is the nested class `BetaManagedAgentsTextBlock.Type`, whose only member was `TEXT`.

Then search for `.type()` reads on those classes. That accessor no longer exists, and `_type()` returns a `com.anthropic.core.JsonValue` instead:

```java
if (message._type().equals(JsonValue.from("agent.message"))) {}
```

Not every hit needs editing, since optional `type` fields keep their enum.